A marketing agency has written reusable instructions for laying out client reports in its house style. The agency's developer wants an agent to pick these up, and she planned to upload them through an API call and combine them with some ready-made packages.

In Claude Managed Agents, such packaged know-how is a skill. On Amazon Bedrock, where Claude Managed Agents is in beta, there is no Skills API and there are no prebuilt skills. Both the upload call and the ready-made packages drop out of her plan.

Skills on Amazon Bedrock are folders. The agency can keep its report-style folder in the sandbox, the place where the session's tools run. If sessions use Amazon Bedrock AgentCore Runtime as their sandbox, the folder can be in Amazon S3 instead. AWS's "Add tools and skills" page has sample requests with skills.